Aquarium hobbyists record water tests in every form imaginable: an old Excel sheet, an export from a smart probe, a photo of a test strip, a page of notes. The developer of a tank-care app wrote a converter that turns everything into CSV before Claude analyzes it, and the converter keeps breaking.

Much of that conversion is unnecessary, because the Claude API's code execution tool, a sandbox where Claude runs code, supports uploads in three groups:

| Type | Formats |
| --- | --- |
| Data | CSV, Excel (.xlsx/.xls), JSON, XML |
| Images | JPEG, PNG, GIF, WebP |
| Text | .txt, .md, .py, .js, etc. |

The old `.xls` sheet and the probe's JSON or XML export count as data files, the test-strip photo qualifies as a JPEG, PNG or WebP image, and the notes can go in as `.txt` or `.md`.